Four pieces of repository state are supplied to Claude for writing a commit with the claude-agent-sdk-python repository's commit command. Current status comes from `git status`, staged and unstaged changes from `git diff HEAD`, the branch from `git branch --show-current`, and recent commits from `git log --oneline -10`. Each command is wrapped in backticks and preceded by an exclamation mark, as in this line:

```
- Recent commits: !`git log --oneline -10`
```

All four lines sit under the Context heading of the Claude Code slash command file `.claude/commands/commit.md`.